Seconds is the time frame given for producing the bigger version of a picture once it has been enlarged, enhanced and sharpened to 2x or 4x. That statement appears in a Claude marketplace listing, which says the larger file is generated in seconds. The plugin making this claim works on images from a MegaScenes library and is named Image Upscaler.